**Rolling out new images to a Docker Compose MCP tunnel without a gap: the first half**

New images need one piece of work before the no-gap procedure for an MCP tunnel in Claude Enterprise begins: follow "Upgrade to a new release", which sets the images. An edit to settings instead starts with the files in `config/`. The procedure also assumes that the install meets the four no-gap conditions on the tunnel client limit, the services and settings in `docker-compose.yaml`, and the MCP servers' Docker network.

Open one shell in the install's deployment directory and stay in it for all five steps:

1. Make the change.
2. Start the new `mcp-proxy`.
3. Start the new `tunnel-client`.
4. Test with tool calls.
5. Stop the first project.

Step 2 names both Compose projects and starts only the proxy:

```bash
OLD=$(docker compose config | sed -n 's/^name: //p'); NEW=mcp-tunnel-$(date +%s)
docker compose -p "$NEW" up -d mcp-proxy && sleep 5 && docker compose -p "$NEW" logs mcp-proxy
```

`OLD` picks the current project's name out of the Compose config, and `NEW` becomes the name of the second project. Both stay set until `unset OLD NEW` closes step 5. Look for `mcp-proxy listening` in the output, and go no further without it.

Step 3 adds the tunnel client:

```bash
docker compose -p "${NEW:?}" up -d && sleep 5 && docker compose -p "$NEW" logs tunnel-client
```

This log has to pass two tests. It must contain `relay authenticated`, and it must be free of any `at capacity` line. Failing either one ends the attempt. Remove the second project with `docker compose -p "${NEW:?}" down` before a retry, and undo or correct the edit immediately, because the first project reads the same files when it restarts.